**`options do not fit plugin.json userConfig`**

In Claude Code, a line with the mod's name, then `hooks module did not load: options do not fit plugin.json userConfig:` and a reason, means the mod's options were rejected. Either an option fails validation against its `userConfig` field, such as a number above the field's `max`, or a required field has no value. Set or change the value. The end of the line names the `pluginConfigs` entry in `settings.json` that holds it.